**Using tools with Claude on Google Vertex from TypeScript**

Tool support reached Anthropic's TypeScript package for Google Vertex in two steps. The first came on 2024-05-30, when version 0.4.0 of the Anthropic TypeScript Vertex SDK added support for tools. More than a year later, on 2025-09-17, version 0.14.0 added client support for a set of helpers named `toolRunner`.